`The process cannot access the file ... because it is being used by another process` is a Claude Code error on Windows that is fixed by clearing the downloads folder and retrying. `running scripts is disabled on this system` and `PSSecurityException` have a different remedy, which is allowing the npm shims to run. One Windows symptom carries no error text: the install command prints script text and nothing installs. Running the complete install command solves that case.